**Support reply: "My Claude token count and my usage don't match"**

Thanks for writing in about the gap between your pre-send numbers and what you saw later. Here is how the figure from Claude's token counting endpoint, the `messages/count_tokens` method, should be read.

Start with a minimal call in the Python SDK. It takes the same structured inputs you would use to create a message, with the system prompt in `system`:

```python
import anthropic

client = anthropic.Anthropic()

response = client.messages.count_tokens(
    model="claude-opus-5-6",
    system="You are a scientist",
    messages=[{"role": "user", "content": "Hello, Claude"}],
)
print(response.json())  # { "input_tokens": 14 }
```

That single number is the input-token total for the request, reported before anything is sent to Claude. Two things can separate it from later figures. First, Anthropic describes it as an estimate, so the input tokens used when you actually create the message can be off by a small amount. Second, the count can contain tokens that Anthropic inserts automatically for system optimizations. You are not charged for those; your bill covers your own content only.

You also mentioned that your research assistant cannot be counted at all. That is expected if it uses web search, web fetch, code execution or tool search. These are server tools, and every server tool other than the advisor tool causes the counting endpoint to answer with `invalid_request_error`, even though the Messages API accepts the same request. The MCP connector triggers the same error. For those requests, call the Messages API and look at the `usage` object in its response, which reports the tokens consumed.